**Three ways to pass a file to the upload call**

Spec sheets reach a solar-panel quoting tool in mixed forms: some as locations on disk, some as handles that other code has already opened. The developer started writing a converter to force them into one format before sending them to Claude.

The Claude Platform Files API makes the converter unnecessary in Python. The `file` argument of `client.files.upload()` accepts a `(filename, content, content_type)` tuple, a `pathlib.Path` or other `PathLike`, or an open binary file object:

```python
from pathlib import Path

uploaded = client.files.upload(
    file=("report.pdf", open("report.pdf", "rb"), "application/pdf"),
)
# or: client.files.upload(file=Path("report.pdf"))
# or: client.files.upload(file=open("report.pdf", "rb"))

print(f"File ID: {uploaded.id}")
print(f"Size: {uploaded.size_bytes} bytes")
```

The tuple states the filename and content type explicitly, while a path is read by the SDK. After the call, `uploaded.id` holds the file ID for use in messages, and `uploaded.size_bytes` gives the size in bytes.